Someone reading a company's documentation may want to ask a question directly and then see which pages support the reply. On the Mintlify documentation platform, answers to such questions arrive with links to the underlying pages of that company's docs. The feature that does this is the Mintlify Assistant, which is powered by Claude, according to Mintlify's listing on the Claude Marketplace.